**Comparison: what changed for Bedrock, Vertex AI and gateway users in Claude Code 2.1.224 to 2.1.228**

Claude Code users on Amazon Bedrock, on Vertex AI or behind a gateway each received a different improvement in this run of releases.

On **Bedrock**, the change was about choice. Claude Code derives a cross-region inference profile from the `AWS_REGION` variable. Version 2.1.224 added a second environment variable, `ANTHROPIC_BEDROCK_REGION_PREFIX`, which tells Claude Code to prefer a specific cross-region inference profile over that derived one.

On **Vertex AI**, the change was about speed of failure. Expired or missing Google Cloud credentials used to cause retries lasting minutes. As of 2.1.228, the same problem produces a failure within seconds.

Behind a **gateway**, the change was about information. Version 2.1.225 taught the usage warning about gateway spend limits, and the limit-reached message now states three things: the cap, its reset time and the operator's message. Unlike the two provider changes, this one carries a stated version requirement on another component, because the gateway has to be on 2.1.225.

One further AWS-related addition belongs to the sandbox rather than to model access. Among the credential-masking options added in 2.1.224, `awsPairs` and `sigv4` provide AWS SigV4 re-signing. They came alongside `decode: "jwt"` with `maskClaims`, which masks with awareness of JWTs, and `extract` with `onExtractNoMatch`, which serve structured env values. None of these works without `network.tlsTerminate`, and only user, managed or `--settings` settings can supply them.